A general counsel wants each library's findings laid out the same way, so she can skim to a decision. The `oss-review` skill in the ip-legal plugin of Anthropic's claude-for-legal repository gives Claude a fixed block for every classified dependency, stating what the deployment model (SaaS, binary, internal or embedded) triggers:

```markdown
### [package@version] — [License]

**Classification:** [Permissive / Weak copyleft / Strong copyleft / Public domain / Non-OSI / Unknown]

**Obligations for our deployment ([SaaS / binary / internal / embedded]):**

- [ ] [e.g., "If we modify and distribute, publish source of our modifications"]

**Risk:** 🔴 Critical | 🟠 High | 🟡 Medium | 🟢 Low

**Recommendation:** [Comply with obligations | Replace with [alternative] | Remove | Attorney review before shipping | Seek commercial license from [vendor]]
```

Each block names the package, version and license, gives its classification, lists obligations as a checklist, rates risk on four levels, and closes with a recommendation: comply, replace with an alternative, remove, get attorney review before shipping, or seek a commercial license from the vendor.